Any stop reason that a Python dispatcher does not list falls through to its default and is handled as a finished Claude answer. That suits `end_turn`, but not a response that broke its schema. If the application uses structured outputs or strict tools with the Messages API on models later than Claude 5.5, extend the usual five cases with one for `schema_enforcement_failed`, placed ahead of `case _:` in the `match response.stop_reason:` block.

```python
match response.stop_reason:
    case "tool_use":
        result = handle_tool_use(response)
    case "max_tokens":
        result = handle_truncation(response)
    case "model_context_window_exceeded":
        result = handle_context_limit(response)
    case "pause_turn":
        result = handle_pause(response)
    case "refusal":
        result = handle_refusal(response)
    case "schema_enforcement_failed":
        result = None  # discard; don't run its tool calls
    case _:
        result = next((b.text for b in response.content if b.type == "text"), "")
```